To confine Claude to certain Amplitude projects when Claude Tag connects by Amplitude sign-in, control which projects the signed-in account belongs to: Claude is limited to the projects that the account has been added to. A second benefit of the same arrangement is traceability, because what Claude does in Amplitude can be traced to a single account. Both results come from creating a dedicated Amplitude user for the connector and choosing it during **Sign in to Amplitude as Claude**.